A video game studio keeps a spreadsheet that maps each claude.ai project to the budget line that pays for it. The tools programmer joins that sheet to usage numbers by hand, and it goes stale whenever a producer starts a new project.

Project tags put that mapping on the project itself. A project tag is a label that an organization attaches to a claude.ai project, and it has two parts: a tag key, such as `cost_code`, and a value, such as `CC-4410`. The studio can set tags on its projects in claude.ai or through the Admin API.

Once projects are tagged, a Claude Enterprise organization can group Usage and Cost Analytics API reports by the tag. This reporting is in beta (header `analytics-usage-cost-2026-08-24`). Each row carries the value inside its `group` object:

```json
"tags": {
  "claude_project": {
    "cost_code": "CC-4410"
  }
}
```